**Isn't a storage change atomic? I figured one new object in our EFS bucket means every request goes there now.**

It isn't atomic. When a workspace changes to customer-owned storage under Enterprise Frontier Safeguards (EFS, in beta), Anthropic's servers don't all pick up the change at once. After new objects appear in your bucket, wait 10 more minutes. Until that wait is over, send only test requests, because the workspace's Sealed Safety Data might go to Anthropic-managed storage instead of your bucket.

New objects are only meaningful if no other workspace writes to that bucket. If another workspace already sends data there, new objects don't show that this workspace's change took effect, so ask your Anthropic account team before you send real traffic.